Starting a whole Claude application just to learn how long a single request shape takes can be skipped. An agent working through the claude-api skill's `latency-optimize` workflow has a script for that job and reads it only when the need arises. The usage steps sit under "The probe - timing one request shape" in `shared/latency-optimization/measuring.md`, and the script they describe, the probe, is `shared/latency-optimization/latency_probe.py`.